Four decades of experience across manufacturing, energy, utilities, telecoms, construction and engineering, aerospace and defense belong to IFS, a global software company. That industrial knowledge is combined with a team of AI specialists in IFS Nexus Black, the builder of AI-powered software whose customers work in five areas: manufacturing, field service, energy, aerospace and defense. Anthropic profiles IFS Nexus Black in one of its customer stories.